A single wrongly marked request doesn't stop its neighbors, and it doesn't cost money. Picture a Claude API batch of 50 summaries in which one asks for the customer's Claude organization to pay. That one is refused and billed to no one, while the other 49 run as usual. This is how Message Batches respond to a request marked for customer payment under Linked billing, a beta feature of Claude Platform OAuth that batches can't use to bill customers.